**Answering questions about a finished round**

What changed, what did the artifact look like afterward, how did each case do, and what did the model actually say? In the `/claude-api hillclimb` loop for improving a Claude-powered app against a fixed eval, each question maps to a file: the diff is `change.patch`, the complete edited artifact is a snapshot such as `skill.md`, case-level outcomes are in `results.jsonl`, the aggregate is in `summary.json`, and each case and repetition has a transcript at `traces/<id>_rep<k>.json`. All of them live in the round's own directory, `vN/`, where N is the round number.